**`unauthorized_client` at the code exchange**

`unauthorized_client` is the error that the code exchange returns when a Linked billing OAuth app (Claude Platform, beta) has no default workspace, the workspace where requests with customers' access tokens run. The exchange is the last step of linking, in which your back end trades a one-time code for a connection to the customer's organization. This refusal doesn't use up the code. Set the workspace, then send the same code again within its 5 minutes.